`browser_toolset_20260801` is Claude's browser use toolset, made up of member tools and billed under standard tool use pricing. With its default members it adds about 6,600 input tokens to a request: about 6,670 on Claude Sonnet 5 and about 6,610 on the other supported models. The member tool definitions and the tool use system prompt make up that amount. Enabling all four optional members adds about 880 tokens, while disabling members with `configs` lowers the count.